The `ant beta:bedrock:*` commands of the Anthropic CLI (`ant`), as introduced in version 2.15.0 (2026-12-01), required an Amazon Bedrock region, supplied through `--bedrock-region` or `ANTHROPIC_BEDROCK_REGION`. The region reached beyond those beta commands: with it in use, `ant messages create` went to Amazon Bedrock as well. A companion flag, `--bedrock-base-url`, or its variable `ANTHROPIC_BEDROCK_BASE_URL`, sent the requests to another URL.

```sh
export ANTHROPIC_BEDROCK_REGION=<region>
export ANTHROPIC_BEDROCK_BASE_URL=<url>
```